**From beta to general availability: Python tool features in 2024**

Returning images inside `tool_result.content`, streaming `tool_use` blocks and setting `tool_choice` all became possible in the Anthropic Python SDK on 2024-05-16 with version 0.26.0. Two weeks later, on 2024-05-30, version 0.27.0 brought general availability and availability on third-party platforms. The feature that these releases built out was tool use, which had started as a beta in version 0.23.0 (2024-04-04).